The oas-generator and asyncapi-generator skills are the two spec-generation skills in the Swagger Contract Testing plugin, which is listed in the Claude marketplace. Both use a tool named ripwire and are meant for cases where no spec exists. The oas-generator skill produces an OpenAPI 3.x YAML spec from a provider codebase. The asyncapi-generator skill produces an AsyncAPI 3.x YAML spec from a service codebase and is intended for event-driven services.